**Q: We'd like to let our connectors supply skills. I read that skills are encrypted with our key on Claude Enterprise, so is there anything about connector skills that isn't?**

Two pieces of data are exceptions. They stay under Anthropic's key even with a customer-managed encryption key (CMEK) on Claude Enterprise, and both arise when an owner turns on skills from connectors.

First, Anthropic caches each connector's list of skills. That cached list holds each skill's frontmatter, such as its name and description, plus the paths, sizes and hashes of its files.

Second, a user can select **Always allow** to let Claude load one of these skills. Anthropic saves that choice for the user, together with the connector's ID and the skill's name and version.